The guideline-generation skill in Tribe AI's Brand Voice plugin for Claude Cowork lists trigger phrases in its description. Among them are "generate brand guidelines", "create a style guide", "extract brand voice", "create guidelines from calls" and "analyze my sales calls for brand voice". It is also meant to activate when a user uploads brand documents, transcripts or meeting recordings for brand analysis, or holds a discovery report and wants it converted into actionable guidelines.